**Claude sent a click, a type and a key press in one turn. The click failed. What about the other two?**

Don't run them, but do answer them. With the browser use tool on the Claude API (`browser_toolset_20260801`), one turn can hold a batch of member calls, meaning calls to the toolset's individual tools. If `left_click` fails, say on a stale element reference, it gets its own specific error. The later `type` and `key` calls each receive a separate `tool_result` marking them as skipped:

```json
{
  "type": "tool_result",
  "tool_use_id": "toolu_01FkP8rTz6uYh2mNq4LsXw7v",
  "toolset_name": "browser",
  "is_error": true,
  "content": "Not executed: an earlier action in this turn failed."
}
```

Each skipped call's result carries that call's own `tool_use_id`, so this three-call batch produces three results.